A trade journalist covering email security wants to know which model a vendor trusts with its hardest reasoning step, and needs a quote from someone who works on it. Anthropic's case study on Doppel says the company ran its self-healing loop, the process that diagnoses missed detections and proposes fixes, on Claude Opus and moved it to Claude Fable in November. Doppel chooses models by testing them and assigns the most capable ones to the hardest problems. Victor Luo, Machine Learning Engineer at Doppel, says: "Claude is a strong fit for the work that requires deep reasoning and cybersecurity judgment." He continues, "In the self-healing loop, that means understanding why a detection failed and turning that insight into an improvement that works."